# Worked example: a user who doesn't know where the claims are

This example follows the discovery step of `LOAD-CLAIMS.md`, the guide that the fraud-detection skill in anthropics/healthcare uses to bring a payer's claims into its schema. The guide tells Claude to "never dead-end": users often can't describe the technical shape of their own claims data, so every "I don't know" earns another question. The goal is about 100 visible rows, reached either through a connection string or file path, or through the person who can provide one.

Claude opens by asking whether adjudicated claims live in a database it can connect to, in files that can be dropped somewhere, or in a named system. The user doesn't know. The guide's next question is *"What do your analysts open when they need to look at a claim?"*, because that tool's connection is a way in. Had this also drawn a blank, Claude would ask who on the data or IT side owns the claims warehouse.

The user answers "Facets". According to the guide, Facets sits on a SQL database, as do QNXT, HealthEdge/HealthRules, Epic Tapestry, Availity and Plexis. Claude asks for a read connection and plans to begin at `CMC_CLCL_CLAIM` and `CMC_CDML_CL_LINE`, the known Facets claim and line tables.

Direct access is refused. Claude then requests a one-time extract of about 6 months of professional and institutional claims, with member IDs, as CSV or Parquet at a readable path. That is enough to build the mapping, and production access can follow. When CSV files arrive, Claude lists their columns:

```
duckdb -c "DESCRIBE SELECT * FROM read_csv_auto('<glob>')"
```

Parquet delivered to S3 or GCS would be sampled with DuckDB's `read_parquet('s3://…/*.parquet') LIMIT 100` instead.